Two checks are worth making before adding cross-session memory to a Claude Managed Agents agent on Google Cloud. One is the session's environment: if it is self-hosted, memory stores aren't supported for that session. The other is the beta headers: a memory store call that includes both `agent-memory-2026-07-22` and `managed-agents-2026-04-01` gets a 400 error, so send the first without the second. These rules apply to the beta memory store feature on Claude Models on Google Cloud (Anthropic managed).